**Q: In a Bedrock agent's memory tool entries in Anthropic's Terraform provider, `name` and `type` look identical. They hold the same value, right?**

Yes. In the public-beta Anthropic Terraform provider, the `anthropic_beta_bedrock_agent` data source reads a Managed Agents agent on Amazon Bedrock, and in each entry of `tools.memory_toolset_20261030.configs`, `type` carries the same value as `name`. An entry has four read-only attributes in total:

- `enabled` (Boolean)
- `name` (String), the memory tool identifier
- `permission_policy` (Attributes), the permission policy for tool execution
- `type` (String), which repeats the value of `name`

An entry whose `name` is "memory_read", for example, also has "memory_read" as its `type`.